Reaching two workspaces from a single C# setup takes one constructed client and one derived copy. In the Anthropic C# SDK, the first workspace id goes into `ClientOptions.ExtraHeaders` when the `AnthropicClient` is built, and the second goes into the copy returned by `WithOptions`. Whichever object a Claude API call is made on determines the value of its `anthropic-workspace-id` header.

```csharp
AnthropicClient client = new(new ClientOptions
{
    ExtraHeaders = new Dictionary<string, string> { ["anthropic-workspace-id"] = "wrkspc_..." },
});

var secondClient = client.WithOptions(options => options with
{
    ExtraHeaders = new Dictionary<string, string> { ["anthropic-workspace-id"] = "wrkspc_other" },
});

var reply = await secondClient.Messages.Create(new MessageCreateParams
{
    Model = "claude-opus-5-6",
    MaxTokens = 1024,
    Messages = [new UserMessageParam { Content = "Hi there" }],
});
Console.WriteLine(reply.ID);
```